`data` and `next_page` are the fields returned by `GET /v1/deployments` in the Claude API's Managed Agents beta. `data` is an array of `BetaManagedAgentsDeployment` objects. `next_page` is an opaque cursor for the following page, and it is null when there are no more results. The cursor is sent back in the `page` query parameter.

```bash
curl "https://api.anthropic.com/v1/deployments?page=page_MjAyNS0wNS0xNFQwMDowMDowMFo=" \
    -H 'anthropic-version: 2026-10-21' \
    -H 'anthropic-beta: managed-agents-2026-04-01' \
    -H "Authorization: Bearer $ANTHROPIC_API_KEY"
```